# One Socket, Two Suppliers: How Agent Skills Reach Claude

An Agent Skill bundles instructions, scripts, and resources into an organized folder, and that folder gives Claude a capability to draw on. In the Messages API, the connection point for every Skill is the code execution tool. A Skill is named in the request's `container` parameter and then runs in the code execution environment.

Think of that connection point as a socket that accepts parts from two suppliers. The first supplier is Anthropic, which builds its own Skills, keeps them maintained, and makes them available to all users. The second supplier is the developer. A custom Skill is uploaded and managed through the Skills API, and it remains private to the workspace that holds it.

The socket does not change with the supplier. A request that uses an Anthropic Skill and a request that uses a custom Skill both need code execution, both fill in the same `container` structure, and both execute in an identical environment. What separates the two kinds is where a Skill comes from and how it is managed, and nothing beyond that. An application that already calls one of Anthropic's Skills therefore has the integration it needs for an uploaded Skill as well.

Discovery follows the same pattern. The List Skills endpoint returns Skills of both origins, so there is one catalog to consult instead of two. When only one kind is of interest, the endpoint's `source` parameter filters the results by origin. A developer browsing what Anthropic offers and a developer checking on the workspace's own uploads use the same endpoint and filter it differently.